**Q: My understanding is that refuted findings get filtered out before the main agent sees them. Right?**

Not in the Claude API orchestration-mode example. After parallel subagents finish their subtasks, a second wave of verifier agents tries to refute each result, and the example returns both the original result and its verifier's verdict to the orchestrator, the main agent loop that called the `Workflow` tool. The orchestrator can then weigh the two together.

Having both matters because verifiers are told to default to refuted when uncertain. A verdict of `refuted: <why>` may reflect contradicting evidence or only the verifier's doubt. With the original finding beside the stated reason and the cited file, line or command output, the orchestrator can judge which case applies.